**`start_page_number` and `end_page_number`**

A Claude API citation for a PDF uses `start_page_number` and `end_page_number` to say where its quote is. Page counting begins at 1. `end_page_number` is one past the end, in the same way as `end_char_index` in a citation for plain text. A quote found only on page 3 produces these values, shown in Python:

```python
"start_page_number": 3,
"end_page_number": 4,
```